How quickly must your alerts fire? That answer decides how often a SIEM (security information and event management) integration polls the Compliance API Activity Feed for Security posture activities, and 5 minutes between runs is one example. The window stays at 4 hours whatever the cadence, so consecutive runs return many of the same activities. Skipping the ones already stored is mandatory, and the field to deduplicate on is the activity's `id`.